A market analyst covering IT services needs a one-paragraph summary of where exactly a big provider plans to use Anthropic's AI. For HCLTech, the answer has three parts. Under the partnership announced on October 21, 2026, HCLTech was bringing Claude into its business in three places. The first was a dedicated Anthropic Business Unit and Center of Excellence, through which HCLTech would build agentic solutions on Claude for its clients. The second was HCLSoftware products, select ones of which would have Claude embedded. The third was AI Force, the platform HCLTech uses to run IT services for clients, which was to receive both Claude and Claude Code. The analyst should also note that HCLTech was designing each of the three with guardrails and human review.